After IT set up Claude Desktop on third-party (3P) on his workstation, a data engineer named Magnus noticed that the tasks and Code sessions he'd run under the previous install weren't in the app. He only cares about recent work and doesn't want everything he ever did.

Step 2 of the **Import from Claude** wizard, labeled **Claude & Code**, fits this. Provided his administrator has turned import on, Magnus opens **Settings > Import & export** and clicks **Import…**. On reaching step 2, the wizard scans his computer for tasks and Code sessions from an earlier Claude Desktop install and lists what it finds. He then chooses how far back to include, which lets him bring over the recent work alone. If `allowedOrganizationUuids` is set under `claudeAiImport`, this local-session option is turned off.